When a project folder sits on a remote machine that a developer manages, Claude Code can run on that machine while the developer works from the Claude Desktop app. The developer adds a connection in the app's Code tab and picks the remote folder. This kind of session, which Anthropic has made generally available, is known as an SSH session.